**Per-round engagement rate and the earlier probe**

The engagement rate in `/claude-api hillclimb` is how often a mechanism, such as a tool call or a memory write, fired in a given round. It is the in-loop counterpart of the wiring probe run before the loop: the probe established that the mechanism can work, and the rate establishes that it did this round. When the eval score of the Claude-powered app moves and the rate does not, noise or a harness artifact is the probable cause. Find out which before stacking another change on top.